**Q: How do I turn PR Steward off, and does it stop right away?**

You turn it off on the **Claude Ship** page, at one of three levels:

- **Organization**: click the **Steward** switch.
- **One repository**: click **Edit** beside it and set **Steward** to **Off**.
- **One author**: add their GitHub username to **Excluded users**.

It doesn't stop everything at once. PR Steward no longer starts on more pull requests, but it keeps working for a time on those that already carry the `claude-pr-steward-watching` label. When you turn it off for one author, that time can be about a week. Removing the label first stops it on those pull requests too.